Higher effort levels bought a higher solve rate at a higher price in one Anthropic coding measurement: 93.1% at $0.22 USD per solved task, 95.5% at $0.30 USD, then 96.5% at $0.75 USD. Those figures are Claude Opus 5.5 at its default, at `high` and at `xhigh`, on 463 problems from the SWE-bench Pro subset (not comparable to public leaderboard scores). The top figure matched Claude Fable 5.2 at `high`, which solved 96.3% for $1.39 USD, at slightly more than half the cost.